A developer who works locally in Claude Code, Cursor, IntelliJ or VS Code and has been using the Dynatrace MCP Server for observability data needs a new setup, because that package is deprecated and its maintenance has ended. For this kind of local development, the plugin's listing in the Claude marketplace points to the GitHub address https://github.com/Dynatrace/dynatrace-for-ai/ and tells users to migrate to Dynatrace-for-AI + dtctl.